**Briefing: the MSApps Java LSP plugin in the Claude marketplace**

MSApps Java LSP is a plugin offered in the Claude marketplace and made by a developer named MSApps. Its listing describes it as "Real-time Java code intelligence for Claude". Four capabilities are named in that description: compile errors, go-to-definition, find references and type info. The plugin supplies them through the Eclipse JDT Language Server, which also goes by the short name jdtls.

*Where it is filed.* The marketplace places MSApps Java LSP in two categories, Engineering and Code. The listing carries an "Add to Claude" link.

*Who stands behind it.* MSApps is the maker, and the developer tier shown for the plugin is Verified. The marketplace explains the tier in one sentence: "Verified plugins come from developers whose identity Anthropic has verified." That definition is about the identity of the developer, so the label tells a reader that Anthropic has confirmed who made the plugin.

*What it contains.* Two items appear under the heading "What's included". The first is a skill called java-lsp. The second is a component called java, marked "Runs on your computer", which means that this part runs on the user's own machine.

In summary, the plugin comes from MSApps, holds the Verified tier, sits under Engineering and Code, relies on jdtls for its Java intelligence, and ships one skill alongside one locally running component.